**Using an existing Standard Webhooks verifier with MCP events**

A receiver that already runs a Standard Webhooks verifier can use it unchanged for MCP event deliveries. SEP-3415, the MCP Events extension created 2026-10-05, defines webhook delivery as a profile of that standard and requires its three headers on every POST: `webhook-id`, `webhook-signature` and `webhook-timestamp`, the last in Unix seconds. MCP adds a single mandatory header of its own, which holds the subscription `id` so that the signing secret can be chosen before the body is parsed. That header is `X-MCP-Subscription-Id`.